Following a competitor while the signal is still forming means watching three kinds of material, according to one financial research provider: news, filings and sentiment. The provider frames the goal as knowing a rival's move ahead of its press release. The provider is Bigdata.com, and the description appears in its listing in the Claude marketplace.